Dmitri owns a bike repair shop and has a Claude Ultra subscription. He's building a tool that drafts repair estimates, and he wants the exact clicks that turn his plan's developer allowance into a usable balance.

He claims the monthly API credits on claude.ai in a web browser:

1. Go to Settings > Billing as a Max or Ultra subscriber. A Team Owner or Primary Owner goes to Organization settings > Billing instead.
2. In the API credits section, select "Link organization."
3. Choose the Claude Console organization that should receive the credits, or create a new one.
4. Review the Supplemental Credit Terms, then link the organization.

The credits appear in that organization's balance, ready to use. Dmitri needs the Owner, Admin, or Billing role in the organization, and he can't switch to another one later without contacting support.